A bookkeeper who handles three small shops wants to see what Claude produces at year end for contractor tax forms before she recommends a tool to her clients. The file to read is `year-end-1099.md`, a reference example for the tax-season-organizer skill in Anthropic's Small Business plugin. It lives in the GitHub repository anthropics/knowledge-work-plugins at `small-business/skills/tax-season-organizer/reference/examples/year-end-1099.md`.

The file is a worked example built on sample data. A made-up digital marketing agency owner named Marcus asks: "I need to send out my 1099s — can you pull together a list of who needs one?" The tax year is 2024. Because the vendors and amounts are samples, she can follow how payments become a finished list without mistaking them for real records. The plugin itself states that it does not provide financial, tax, legal, or HR advice.